A request like "Run a pentest against my staging endpoint" or "What's alarming in my Grafana dashboards?" can be typed into Claude Code in plain language, as can "Investigate why my service is returning 500 errors" and "Scan this directory for security vulnerabilities". Before giving such prompts, the user installs a plugin and then configures AWS credentials. The plugin in question is AWS Agents for DevSecOps.